**Stale exports look like current data**

Nothing in the wording of a breakdown diagnosis reveals whether it rests on current data or on an old sensor window and old maintenance history; the two read exactly alike. The usual way this goes wrong is a scheduled export that has stopped without anyone being told. For that reason Claude is instructed to verify how fresh every export-sourced input is and to state each one's age in what it returns. The instruction is part of breakdown-to-next-report, a Claude for Manufacturing plugin skill.